**Keeping built-in auto mode environment entries**

Built-in auto mode environment entries can all be displaced by a managed list. With Claude Code 2.1.326, dated November 16, 2026, that full replacement extended to Claude Desktop and to Agent SDK apps. Administrators have two remedies for a managed `autoMode.environment` list: copy the built-in sensitive-target entries into it, or include the entry whose absence causes the replacement, `"$defaults"`.